**Worked example: when does Claude prompt caching pay for itself?**

Prompt caching on the Claude API charges a premium to write a prefix into the cache and a discount to read it back. This example counts cost in multiples of the base input price of the prefix, so one uncached request costs 1×.

The write price depends on the TTL (entry lifetime) chosen on the breakpoint:

```json
"cache_control": {"type": "ephemeral"}              // 5 minutes, write costs 1.25×
"cache_control": {"type": "ephemeral", "ttl": "1h"} // 1 hour, write costs 2×
```

The read price depends on the model:

| Model | Read multiple | Read price |
|---|---|---|
| Claude Fable 5.2, Mythos 5.2 | 0.025× | $0.20/MTok |
| Claude Fable 5.1, Mythos 5.1 | 0.025× | $0.25/MTok |
| Claude Opus 5.6, Opus 5.5 | 0.05× | $0.20/MTok |
| Claude Sonnet 5.6, Sonnet 5.5 | 0.05× | $0.10/MTok |
| Other models | about 0.1× | varies |

Take Claude Sonnet 4.6, where a read is about 0.1×.

With the 5-minute TTL, the first request writes and the second reads. The total is 1.25× + 0.1× = 1.35×, against 2× for two uncached requests. Two requests are enough.

With the 1-hour TTL, the write alone costs as much as two uncached requests. After one read the total is 2.1× against 2×, which is still a loss. After a second read it is 2× + 0.2× = 2.2× against 3×. At least three requests are needed.

On a model with cheaper reads, the read term shrinks in proportion. For Claude Opus 5.5 at 0.05×, the two-request total on the 5-minute TTL is 1.30×, and the three-request total on the 1-hour TTL is 2.1×.

What the longer TTL buys is survival across pauses in bursty traffic. It needs more reads than the 5-minute TTL to recover its write cost.